**Dashboard specification: a daily Claude Code activity panel**

*Data feed:* the Claude Code Analytics API, an Admin API endpoint that returns daily aggregates. It is not a real-time feed, and responses include only data older than 1 hour.

**Tile A, "Sessions started."** Sum `core_metrics.num_sessions`. The field counts distinct Claude Code sessions initiated by the record's actor, meaning the user or API key behind the activity.

**Tile B, "Lines changed by Claude Code."** Draw two bars, one for `core_metrics.lines_of_code.added` and one for `core_metrics.lines_of_code.removed`. Both are totals across all files.

**Tile C, "Commits and PRs through Claude Code."** Use `commits_by_claude_code` and `pull_requests_by_claude_code`, also in `core_metrics`. The tooltip should state that these are git commits made with Claude Code's commit functionality and pull requests made with its PR functionality.

**Tile D, "Tokens by model."** Stack `input`, `output`, `cache_read` and `cache_creation` from each `model_breakdown` entry's `tokens` object, grouped on `model`, an identifier such as `claude-opus-5`. The last two series are the cache-related usage.

**Tile E, "Proposals accepted and rejected."** Show paired counts for `edit_tool`, `multi_edit_tool`, `write_tool` and `notebook_edit_tool` from `tool_actions`.

This Python function builds tile D from `records`, the combined `data` arrays of all pages for the day:

```python
from collections import Counter, defaultdict

def tokens_by_model(records):
    totals = defaultdict(Counter)
    for record in records:
        for entry in record["model_breakdown"]:
            totals[entry["model"]].update(entry["tokens"])
    return totals
```

*Acceptance check:* given one record with 5 sessions, 1543 lines added, 892 removed, 12 commits and 2 pull requests, tiles A to C must display exactly those numbers.